An engineer paged about HTTP 429 responses from the Claude API has to decide whether traffic is too fast or the tier's monthly spend cap has been used up. The error type is no help, since both situations report `rate_limit_error`. A response caused by the spend cap omits the `retry-after` header. On the Messages API there is also an explicit marker to check: `error.details.error_code` holds the value `enforced_spend_limit_reached`.